A book-club recommendation agent works well until its developer adds calls for keeping notes on what each group has read. Those new raw HTTP calls come back with status `400`. Playing safe, she had listed two opt-in values on them: the one her agent calls use and the one for the new endpoints.

Sending both is the cause. On the Claude API, `/v1/memory_stores` and its sub-resources are beta endpoints that require `agent-memory-2026-07-22` on every request. It replaces `managed-agents-2026-04-01`, the Claude Managed Agents value, and a request carrying both returns a `400` error. The fix is one value:

```http
anthropic-beta: agent-memory-2026-07-22
```

Calling through the SDK's `client.beta` namespace avoids the mistake, since the SDK sends the correct header for each endpoint. Claude Managed Agents for Amazon Bedrock differs: its memory store endpoints take `managed-agents-2026-04-01`.